Hana leads the technical team at an online language school that uses Runway. A colleague who has since left set up the school's real-time avatars and its routing between models. Hana now has to look after both, and she wants to review the routing choices that were recorded earlier.

The Runway Dev plugin, listed in the Claude marketplace on claude.com, fits her situation once it is connected to her Runway Dev account. With that connection in place, the plugin lets her manage Model Routers, manage existing real-time avatars, and inspect recorded routing decisions. The wording on avatars matters: the listing describes management of avatars that already exist, which matches the ones her colleague left behind. Hana's steps are to connect the account first, then work with the Model Routers and avatars, and inspect the recorded routing decisions to review past choices.